**Q: I broke our Claude token usage out by team through the analytics API, and each row has an ID like `rbac_group_012rppKaSVsmTo6NqRDXQXNF`. Can I reuse that to pull one team, or do I need a lookup step?**

You can reuse it directly. In Anthropic's Get Token Usage By Dimension endpoint (`GET /v1/organizations/analytics/usage`, in beta), `group.rbac_group_id` names the RBAC group, meaning the team, that the usage is attributed to. The activity resources use the same tagged `rbac_group_...` spelling, so a team has one ID across resources, and it works as an `rbac_group_ids[]` filter value. The field is populated only when `rbac_group_id` is in `group_by[]`.

```bash
curl -G https://api.anthropic.com/v1/organizations/analytics/usage \
    -H 'anthropic-version: 2026-10-21' \
    -H 'anthropic-beta: analytics-usage-cost-2026-08-24' \
    -H "Authorization: Bearer $ANTHROPIC_API_KEY" \
    -d 'starting_at=2026-09-01T00:00:00Z' \
    -d 'group_by[]=rbac_group_id' \
    -d 'rbac_group_ids[]=rbac_group_012rppKaSVsmTo6NqRDXQXNF'
```

The call needs an API key with the `read:analytics` scope or an Admin API key.